**Why would the age of an Admin key matter to the Compliance API?**

*Two keys, same linked Console org. The one made today works, and the older one gets a 400.*

Timing determines how far a key reaches. In a linked Claude Console organization with Enterprise Frontier Safeguards, a key created before the Compliance API turned on for that organization alone can cover every organization under the parent. The Compliance API rejects such a key with a 400 `invalid_request_error` whose `error.details.error_code` is `api_key_not_restricted_to_organization`. A Console Admin API key newly created in that organization is restricted to it, which fits what you observed. Switch the integration to the new key and resend.